**The eleventh job never appears**

A food-truck festival's organizer asks one agent to launch a separate bulk job for each of twelve vendor categories. Ten show up on the dashboard, and the developer suspects the session has used up a lifetime allowance.

No such allowance exists. These jobs are dynamic workflow runs in Claude Managed Agents (beta), runs the agent starts for work with many pieces, and runs over a session's life are unlimited. The cap is on runs open at once: 10 per session by default, idle runs included.

A start at that limit is refused. No run is created, the agent's tool call gets an error, and a `workflow_run.error` event reports it with `workflow_run_id: null` and `error.type: "max_workflow_runs_error"`. The dashboard can match on that error type and then wait for a `workflow_run.status_ended`, or ask the agent to stop a run, since a paused run might not end by itself.